# Worked example: moving a ZDR team to Claude for Enterprise

A company already runs Claude Code with Zero Data Retention (ZDR) through pay-as-you-go API keys. Its engineering lead, Priya, wants administrative features such as per-user cost controls and audit logs. Under ZDR, Anthropic doesn't store Claude Code prompts and responses after returning them, except to comply with law or combat misuse.

**The migration.** Organizations in this position can transition to Claude for Enterprise, where ZDR is available to qualified accounts, and gain the administrative features while maintaining ZDR for Claude Code. Priya contacts her Anthropic account team to coordinate it.

**The developers' wish list.** Her team sends four questions about the new organization.

- *Can we run cloud sessions?* No. They need server-side storage of session data, including conversation history with prompts and completions, so ZDR disables them. Starting one from the Desktop app makes no difference.
- *Will we get Chat and Cowork unified?* No, since that experience requires cloud sessions.
- *Can I follow a session from another device with Remote Control?* No. Remote Control keeps the session transcript on Anthropic servers to sync the conversation across devices, and it is disabled under ZDR.
- *Can we report problems with `/bug`?* No. `/bug`, `/feedback` and `/share` all submit feedback, which sends conversation data to Anthropic, so all three are off.

Priya lists cloud sessions, unified Chat and Cowork, Remote Control and feedback submission as unavailable in her rollout notes for the ZDR organization.